**Q: New to this. The URL for responding to a review case has a `{case_id}` placeholder. What goes there, a message ID?**

It takes the ID of the case, not of a message. In the Claude API's beta Respond to Review Case endpoint, `case_id` is a string path parameter identifying the compliance review case, and case IDs have the form `rvc_...`. The path is:

`POST /v1/compliance/review/cases/{case_id}/respond`

Individual messages are identified separately, by the `item_id` values in the case's `transcripts`. Those belong in the optional `verdicts` array of the request body, while the `rvc_...` value belongs in the URL.